A professor running a housing clinic hears that a student just interviewed a tenant whose landlord's name sounds familiar. She wants to know whether the write-up will catch the chance that the clinic once represented him.

Step 4 of `/legal-clinic:client-intake`, a skill in the legal-clinic plugin of Anthropic's claude-for-legal repository, covers this. It tells Claude to follow the conflict-check process described in the clinic's CLAUDE.md configuration file and, at minimum, to check three things:

- opposing party names, and whether the clinic represents or has represented them
- related parties with whom the student or clinic might have a conflict
- positional conflicts, meaning the case asks for something that would hurt another clinic client

The instruction is "Don't resolve the conflict — surface it." Claude flags the landlord's name for professor review, and resolving any conflict stays with her.